Two Ruby developers can name the same model and service tier differently, and both Claude API calls are valid. One writes literals, as in the code below. The other writes `Anthropic::Model::CLAUDE_OPUS_5_6` and `Anthropic::MessageCreateParams::ServiceTier::AUTO`, which keeps the tagged type information that those constants carry. The Anthropic Ruby SDK allows either style because its enum parameters have what it calls a "relaxed" type.

```ruby
anthropic = Anthropic::Client.new
anthropic.messages.create(
  max_tokens: 1024,
  messages: [{role: "user", content: "Hello, Claude"}],
  model: :"claude-opus-5-6",
  service_tier: :auto
)
```